**Q: Which part of a telemetry destination response tells me how trace export is configured?**

**A:** Look at the top-level `traces` object returned by the Claude API's Retrieve a Telemetry Destination endpoint, `GET /v1/organizations/telemetry_destinations/{destination_id}`. It contains `content_mode`, the boolean `enabled`, an `endpoint_url`, and `max_content_bytes`. The example response for this OpenTelemetry destination shows it as:

```json
"traces": {
  "content_mode": "metadata_only",
  "enabled": true,
  "endpoint_url": "endpoint_url",
  "max_content_bytes": 0
}
```

Here `"metadata_only"` is an example of a `content_mode` value. An `endpoint_url` field appears in two places in the response, once at the top level and once inside `traces`. Delivery results such as `last_error` are found elsewhere, under `delivery_health.traces`.